Follow a reply backward through a Claude Enterprise MCP tunnel: it leaves the Model Context Protocol (MCP) server, reaches the proxy, and continues encrypted through the tunnel client to Claude at Anthropic. The request had come the opposite way after a member used the connector, staying encrypted until the proxy decrypted it for the server. Neither trip starts the connection. It was opened earlier from within the customer's network and kept open by the tunnel client, `tunnel-client`.